**`managedProjects`**

`managedProjects` is the configuration key with which an administrator of Claude Desktop on third-party platforms (3P) adds prepared projects to every user's projects. Each of these ready-made projects carries instructions for Claude that the administrator writes. The key requires Claude Desktop 20.10192.0 or later. A version earlier than that doesn't recognize `managedProjects`, so the order matters: update the devices first, and only then list the projects under the key.